Before presenting Claude Code figures to the board, a chief technology officer asks her staff an uncomfortable question: do these totals cover everyone, or only some of the developers? A report with gaps would undermine her argument. The on-demand webinar "How to control costs and show ROI for Claude Code on Google Cloud" covers keeping cost and access data accurate at the infrastructure level. Its stated purpose for doing so is that the numbers being reported reflect what is happening across every developer's session. The webinar works with the Claude apps gateway on Google Cloud, which it configures to govern spend and access, and it uses the data that the gateway produces to build a business case.